Symptom: `claude-opus-5-6` uses one sentence about rate limits, yet the citation's `cited_text` contains several paragraphs. The cause lies in how the content was packaged for the Claude Messages API, because citations cover whole text blocks and cannot select a substring inside one. The remedy is to cut the material into shorter, focused blocks, for instance one for rate limits and another for error handling, which creates finer citation boundaries. Make the change in the `content` array of the `search_result` block that carries your text.